Roughly 5px is all that remains of a 16px checkbox after a 3840x2160 screenshot is compressed to 1280x720, which makes the target harder to hit. With Claude 4.6 models, developers can limit this loss by screenshotting only the relevant portion of the screen, using display scaling to enlarge UI elements, or capturing at a lower DPI. Claude Opus 4.7, with its higher resolution limit, is the other option for 4K+ displays. Anthropic gives this example and advice in its computer and browser use guide of May 13, 2026.